Custom roles that can use chat in a Claude Enterprise organization were set to gain a capability on January 15, 2027: having Claude search the web and read pages that are linked. Anthropic's December 16, 2026 changelog announcement made exceptions for organizations on K-12 programs and for those with HIPAA or CMEK. What those roles would receive is the web search feature.